Context editing, which selectively clears tool results and thinking blocks from Claude conversation history, is available in beta via the Messages API on seven platforms. They are the Claude API, Amazon Bedrock, Amazon Bedrock (bedrock-runtime), Claude Platform on AWS, Claude Models on Google Cloud (Anthropic managed), Claude Models on Google Cloud (Google managed) and Microsoft Foundry. Its beta header is `context-management-2025-06-27`.